# Design note: where identity, billing and inference come from in a Claude Code rollout

This note groups the six ways an organization can configure Claude Code access by who signs developers in and what the administrator has to do.

**Anthropic subscription: Claude for Teams or Enterprise.** This is the recommended option for most teams. Developers authenticate with claude.ai accounts. The administrator subscribes to Claude for Teams, or contacts sales for Claude for Enterprise, and then sends invitations from the admin dashboard. Team members install Claude Code and log in.

**API billing: Claude Console.** Organizations that prefer API-based billing start from a Console account, either one they already have or a new one. Users arrive in one of two ways: through SSO (single sign-on), or by bulk invitation, using **Invite to organization** on the Members page at platform.claude.com/settings/members.

**Self-hosted: Claude apps gateway.** Here the organization runs the gateway itself. The gateway signs developers in through the organization's identity provider (IdP) and sends inference to whichever cloud provider the organization has configured, so identity and inference come from systems the organization chooses.

**Cloud providers.** The remaining three options are Amazon Bedrock, Google Cloud's Agent Platform, and Microsoft Foundry.

**A constraint to plan around.** Claude Code v2.1.242 or later offers a keyless Console sign-in, which stores an OAuth token as an Anthropic profile and creates no API key. Developers won't see that option when Claude Code runs against a cloud provider, such as the three above or Claude Platform on AWS. A rollout built on one of those providers shouldn't tell developers to look for it at the `/login` prompt.